**What `<<: *hardening` merges into each MCP tunnel service**

`<<: *hardening` opens the definition of `setup`, `mcp-proxy` and `tunnel-client` in the reference Compose file for a Claude Enterprise MCP tunnel. It merges this YAML anchor into the service:

```yaml
x-hardening: &hardening
  user: "65532:65532"
  read_only: true
  security_opt:
    - no-new-privileges:true
  cap_drop:
    - ALL
  logging:
    options:
      max-size: "10m"
      max-file: "3"
```

The user and group match the owner of the host's `data` directory, which you create with `sudo install -d -m 0700 -o 65532 -g 65532 data`.